Reviewing a colleague's model comparison, a data scientist sees that only 20 of 50 benchmark tasks were used and that number 7 is absent. She asks how the set was chosen.

The set is the tau2-bench airline subset from the Picking the Right Model workshop (anthropics/cwc-workshops), and the eval-audit-and-sweep skill's tau2-bench reference lists its makeup by passes out of 3 trials. Five tasks are hard but solvable: Haiku passed 0/3 and Opus at high effort passed 2-3/3. All 5 tasks that Haiku passed 1/3 are included, as are all 8 tasks that Haiku passed 2/3. Two easy anchors bring the total to 20. Task 7 was excluded because no configuration solved it. The reference names these models simply as Haiku and Opus-high; its sweep uses `claude-haiku-4-5` and `claude-opus-4-7`.